In a screenwriting app, the main agent gives every character in a script a helper agent that tracks that character's voice. When a writer adds a 26th character, no new helper starts, even though most of the existing ones have been quiet for an hour.

Quiet helpers still take up space on a self-hosted Claude Managed Agents server. Each helper is a subagent thread, and `limits.max_live_subagent_threads` (`CMA_LIMITS__MAX_LIVE_SUBAGENT_THREADS`) caps how many one session can hold at once. The default is `25`. A thread counts until it's archived or terminated, so an idle thread counts too, and at the limit the agent can't start another subagent.

The app has two ways forward. It can archive or terminate the threads of characters whose scenes are finished, or the operator can raise the value for large casts. The setting accepts `1` through `4000`.